A podcast show-notes generator is built on the Anthropic Rust SDK (beta). Its maintainer learns of a Claude API request parameter that she wants to send, but the params builder in her version offers no method for it. She starts sketching a raw HTTP request to replace the typed call.

The typed call can stay. The SDK supports API features that it has no types for, and `extra_field()` is the tool for sending a parameter. Call it on the built params with the parameter's name and value, then send the request as usual:

```rust
let params = params.extra_field("new_parameter", true);
let message = client.messages().create(params).await?;
```

In this code, `"new_parameter"` and `true` are placeholders for the real name and value. The rest of the generator's request is still assembled with `MessageCreateParams::builder()` and sent with `client.messages().create()`.